An insurance quote from a Claude support chatbot can fail in two ways: Claude may misjudge when a quote should be generated, or the quote may be inaccurate. Because a successful customer interaction depends on such information, the benchmark allows no errors and is set at 100 percent accuracy. The metric that tracks Claude's decision to produce informational content, along with the relevance of what it produces, is called content generation effectiveness.